**`tab_id` and `active` rules inside `browser_state`**

`tab_id` identifies a tab in a `browser_state` block, the tab report of the Claude API's browser use tool (`browser_toolset_20260801`). No two entries may share one. A non-empty `tabs` list needs exactly one entry with `active: true`, a `tab_opened` change must refer to a listed `tab_id`, and fields must stay within their limits, or the request fails with `invalid_request_error`. This block satisfies the rules:

```json
{
  "type": "browser_state",
  "tabs": [
    { "tab_id": "tab-1", "title": "Documentation", "url": "https://example.com/docs", "active": true },
    { "tab_id": "tab-2", "title": "Pricing", "url": "https://example.com/pricing" }
  ],
  "state_changes": [{ "type": "tab_opened", "tab_id": "tab-2" }]
}
```